Scott Wu, CEO of Cognition (the maker of the AI software engineer Devin), told Anthropic in a Q&A that his company's engineers had stopped typing code. "Right now, our engineers at Cognition don't type code anymore," he said, explaining that a person can just give instructions and prompts to agents and have them go work on the task. Wu said that he loves typing code, but he predicted that people will not need to do it for all that much longer.